A ticket at a robotics lab reads "encrypted uploads to Claude: blocked," closed after the developer made the screener refuse files with tags it couldn't read. A teammate reopens it after an encrypted ZIP file of test data is accepted.

The teammate is right. In Inference hooks file checks (beta), available to Claude Enterprise organizations, the AI security server reads the Microsoft Purview sensitivity label answer in `file.sensitivity_labels.type`, and encrypted files don't all share one answer. An encrypted ZIP file normally gives `not_applicable`. A PDF that opens with no password normally gives `found`. Neither reaches a rule that denies `unreadable`, the answer for a file that can hold a label Anthropic couldn't read.

Denying `unreadable` is therefore no way to block every encrypted upload. For the ZIP file, the verdict must come from the frame's other fields, and its content if sent.